**The `web_search` system prompt in the "Tool choice" notebook**

The Claude Cookbook "Tool choice" notebook (published May 15, 2024) defines a simulated `web_search` tool and offers it to Claude Haiku 5.5 through the Claude API with `tool_choice={"type": "auto"}`, the setting that lets Claude decide whether to call a tool. Its system prompt steers that decision with these instructions:

```
Answer as many questions as you can using your existing knowledge.
Only search the web for queries that you can not confidently answer.
If you think a user's question involves something in the future that hasn't happened yet, use the search tool.
```

The full prompt also includes a line that gives today's date.